# Worked Example: One Session from the Customer's Side

This walk-through follows an imagined support session on a website that uses the Zoom Cobrowse SDK, a library for live co-browsing. The behavior shown is as described by the zoom-cobrowse-sdk skill in the partner-built Zoom plugin of Anthropic's knowledge-work-plugins repository.

**Before the session.** The site's developers have integrated the customer role into the website, for which both CDN and npm are options. This role has `role_type` 1 and stands for the user who shares their browser session. The developers have also set up privacy masking, which selects sensitive form fields by CSS selector.

**The agent connects.** A support agent joins and sees the customer's activity on the page. The masked form fields are hidden from the agent.

**The page is marked up.** Annotation tools are used to draw attention to part of the page. The SDK offers drawing, highlighting, a vanishing pen and a rectangle, along with a color picker.

**The customer opens a new tab.** The session carries on. The SDK calls this multi-tab persistence.

**The customer refreshes the page.** Auto-reconnection restores the session, and the window for this recovery is 2 minutes. The skill adds that third-party cookies must be enabled for reconnection after a refresh.

**Throughout.** As the state of the session changes, the SDK emits session events in real time.